The Claude Tag API, the beta API that Claude Enterprise organizations use to read and change Claude Tag settings on Slack channels and workspaces, is called with an Admin API key. The organization's primary owner creates that key in claude.ai and gives it the `read:claude_tag` or `write:claude_tag` scope. Claude Platform (Claude Console) organizations do not have access to this API.